**Relative path references in `ant apply`**

A relative path is how one file in an `ant apply` project points at another. `ant apply` (`ant` CLI 1.30.0 or later) creates and updates Claude API resources from files and replaces each such path with the real resource ID. Agent and skill references are pinned to the version just applied, so editing a referenced agent file or skill updates every resource that references it in that run. Paths also work inside objects, and sibling keys such as `access` are kept:

```yaml
# frontmatter excerpt of deployments/nightly.md
resources:
  - path: ../memory_stores/review-notes.yaml
    access: read_write
```